**Running tens to hundreds of background agents in Claude Code**

Taking on larger, more complex tasks was the stated purpose of a feature in which Claude coordinates tens to hundreds of agents working in the background. Starting one takes a request: the user asks Claude to create a workflow. Typing `/workflows` afterward shows that user's runs. Claude Code shipped the capability in release 2.1.154 under the name dynamic workflows.